**Verify** is the button that begins the final step of linking an AWS account, Google Cloud project, or Azure subscription in Anthropic's Verification Portal. Click it and wait for the portal to say that the account is linked. Next, follow any further prompts and click **Done**. That button opens the account's page, where the status reads **Linked**.